**How should we prioritize a stalled rollout of the Claude Enterprise MCP tunnel on Kubernetes? Nobody has complained, so I filed it as a backlog ticket.**

Pull it out of the backlog and fix it now. When the new pods fail to become Ready, meaning connected to Anthropic, the pods that still serve are the old ones, and they serve only until they restart. The absence of complaints reflects that temporary state.

List the pods to see where the rollout stands:

```bash
kubectl -n mcp-tunnel get pods -l app.kubernetes.io/component=gateway
```

Then correct whatever stalled the rollout. You are finished when no old pod is left and each new pod is Ready. Substitute your own install name for `mcp-tunnel` if you chose a different one.